To remove outdated guidance from a Claude Tag Bundle (a named set of access attached to Slack channels or workspaces) without writing a replacement, use the same update call that replaces instructions and send no characters in the text. In the Python SDK for the beta Claude Tag API, available to Claude Enterprise organizations only, that means passing `instructions=""` to `bundles.update`:

```python
client = anthropic.Anthropic()

client.beta.organization.claude_tag.bundles.update(
    "capp_011CZkZjLP1cWxj5EtMmdgbq",
    instructions="",
)
```